**My UI has a tab for each subagent. Opening a tab should show what already happened and also follow along live. Which calls?**

Claude Managed Agents (beta) has one operation for each half, both scoped to a session thread, the per-subagent event stream in a multiagent session.

For the history, use ListThreadEvents, which returns past events for that thread and is paginated. For the live view, use StreamThreadEvents, which streams the thread over SSE (server-sent events).

```
GET /v1/sessions/{session_id}/threads/{thread_id}/events
GET /v1/sessions/{session_id}/threads/{thread_id}/stream
```

In Python and TypeScript, both methods sit under `threads.events`: `client.beta.sessions.threads.events.list` for history and `client.beta.sessions.threads.events.stream` for streaming. The stream's URL ends in `/stream` directly after the thread ID, with no `events` segment, even though the SDK method name has one.